**Q: A teammate wants to cut our Claude API bill by moving our agent to a smaller model first. I suggested prompt caching and he called it a rounding error. Who's right?**

Anthropic's measurements are on your side. Prompt caching was the largest single cost lever on every model and benchmark it measured, and at high hit rates it cut agent-loop cost several-fold. An agent resends its system prompt, tool definitions and all prior turns with each request. Caching doesn't stop that resending, but it bills the already-cached part at the model's cache-read rate, a small fraction of base input that differs by model. It also leaves output quality alone, whereas a model change trades cost against capability. The measured gain is directional, so confirm it on your own workload.